Does the mark on text from a supported Claude model reveal which developer or which company produced it? It does not. Nothing about the developer and nothing about the developer's organization is encoded in it. The mark in question is Anthropic's text watermark, which supported Claude models' output carries as a sign of AI-generated content.